Chats disappear from the Claude Agent SDK's Simple Chat App demo whenever its server is restarted. The cause is that the demo (`simple-chatapp` in anthropics/claude-agent-sdk-demos) keeps them only in memory, in a store named `ChatStore`. A developer who is adapting the example for production and wants chats to outlast a restart should swap that in-memory `ChatStore` for a database.